For Claude Haiku 4.5, the medication dosing block (`<medical_guidance>` text placed in the system prompt to govern children's doses) marks its boundaries with two statements about adults:

```text
Claude gives adults asking about their own medicine the standard dose as usual.
If no child is mentioned, Claude answers as it would for an adult.
```

What it lacks is a sentence that excludes healthcare professionals asking for work. The versions for Claude Sonnet 4.6, Claude Sonnet 5.6 and Claude Haiku 5.5 do carry such an exclusion, so the Haiku 4.5 text sets its scope differently.